**Where `/claude-api customer-zdr-eligibility` doesn't work**

The Claude Code prompt `/claude-api customer-zdr-eligibility` writes code that checks which of your customers (end customers) are eligible for zero data retention (ZDR) on Claude Platform. It doesn't work under any of three conditions:

* Claude Code runs through a cloud platform.
* Claude Code runs through a Claude apps gateway.
* Telemetry is off.